The cold-start interview in Anthropic's employment-legal plugin (claude-for-legal repository) asks what makes a termination high-risk and suggests several flags: a recent complaint of harassment, discrimination or whistleblowing; a recent return from protected leave; membership in a protected class combined with thin documentation; and anything else that has caused the user trouble before. The answers feed the /termination-review skill, which checks every future termination memo against these flags before it concludes.